**Q: I finish my projects in a different editing program. Am I right that I can take work done with the Descript plugin for Claude over to it?**

That's right. Once an edit has been made with the Descript plugin for Claude, its marketplace listing gives three ways to continue. You can export captions or a timeline for another editor, which is the route that fits your workflow. You can also publish the video, or open the project in the Descript editor and finish it by hand. A webinar you had Descript trim from Claude, for instance, could be published as it stands, adjusted manually in Descript, or exported as a timeline for the other editor.